**Where do I start when moving my Python Claude support bot out of prototype? I keep sketching big diagrams and writing no code.**

Start with one small piece: a simple API wrapper around the chatbot code you already have. That is step one of integrating Claude into a support workflow. A Python web framework such as Flask or FastAPI can expose the code as an HTTP service, though those two are examples and neither is mandatory.

The contract can be minimal. The service could accept whatever the customer typed and reply with the Assistant response (Claude's answer) in its entirety. Once that wrapper exists, step two is the web interface for customers.